Message threads are built for long-running agents on the Claude Messages API. They are a beta feature, enabled with the `message-threads-2026-08-12` header. The first request delivers the whole conversation, and the server keeps it for a short time. From the second request onward, the agent uploads just the messages added since the previous response, together with that response's `id`. The payoff is a faster time to first token (the wait before Claude's output begins), and it is greatest in long conversations and long agent loops.